Which genes separate the immune cells from the cancer cells on a tumor slide? An oncology researcher asks this after labeling his spatial data by cell type. He used resolVI, the semi-supervised spatial model in `scvi.external`, and saved its refined labels in `adata.obs["resolvi_celltype"]`. The spatial transcriptomics reference of the scvi-tools skill, part of Anthropic's Bio-Research plugin in the anthropics/knowledge-work-plugins repository, runs differential expression directly on the trained model. The `groupby` argument names the label column, and `group1` and `group2` name the two cell types to compare. `T_cell` and `Tumor` are example labels, so he substitutes names from his own annotations.

```python
de_results = model.differential_expression(
    adata,
    groupby="resolvi_celltype",
    group1="T_cell",
    group2="Tumor"
)

print(de_results.head(20))
```